# Code review: environment setup for an SDK caller of Claude Code

The change under review prepares the environment for a program that drives Claude Code through the SDK:

```bash
export CLAUDE_CODE_ACCOUNT_UUID="$ACCOUNT_UUID"
export CLAUDE_CODE_USER_EMAIL="$USER_EMAIL"
export CLAUDE_CODE_ORGANIZATION_UUID="$ORG_UUID"
```

The author also proposes enabling simple mode (`CLAUDE_CODE_SIMPLE`) and keeping a hand-written table of the effort levels each model accepts.

**Account variables: approved.** Claude Code 2.1.51 (February 24, 2026) added these three variables so that SDK callers could provide account info synchronously. They eliminated a race condition in which early telemetry events lacked account metadata. Please record 2.1.51 as the minimum version.

**Simple mode: needs discussion.** This project depends on its hooks and its CLAUDE.md file. Since 2.1.50 (February 20, 2026), simple mode has also disabled MCP tools, attachments, hooks and CLAUDE.md file loading, for a fully minimal experience. Editing is not the obstacle, because 2.1.49 (February 19, 2026) gave simple mode the file edit tool alongside the Bash tool. Either leave simple mode off or accept losing those four things.

**Effort table: replace it.** Effort is the setting that balances speed against thoroughness. SDK model info gained `supportsEffort`, `supportedEffortLevels` and `supportsAdaptiveThinking` in 2.1.49, so consumers can discover a model's capabilities by reading those fields.

**Comment on defaults.** Avoid assuming one effort default everywhere. In 2.1.68 (March 4, 2026), Opus 4.6 began defaulting to medium effort for Max and Team subscribers, changeable anytime with `/model`, and the keyword "ultrathink" returned as a way to enable high effort for the next turn.